Passing every event type an app cares about as a preview request gets a Claude Managed Agents (beta) stream rejected with a 400. Live previews, which signal or show an event before its buffered form arrives, can be requested for just two types: `agent.message` and `agent.thinking`. A second rule limits the request to 100 values, and exceeding it brings the same status. In both cases the error names the parameter at fault, `event_deltas`.